**Under 60 characters: the header of a self-documenting command**

Fewer than 60 characters is the length given for a clear, actionable summary of a Claude Code slash command, written in the `description` field. Three more YAML fields sit beside it at the top of the file: `argument-hint: [arg1] [arg2] [optional-arg]`, `allowed-tools: Read, Bash(git:*)` and `model: sonnet`, where the values shown are examples. These four frontmatter lines open the "Complete Command Template" in `documentation-patterns.md`, a reference of the command-development skill in the plugin-dev plugin.